**Is there any risk in rebuilding `tools` from scratch in my update script instead of starting from what the agent has now?**

There is. On Amazon Bedrock, where Claude Managed Agents is in beta, an agent update replaces `tools` (C#, Go: `Tools`) with what you send. Suppose the current agent has a `configs` entry, a per-tool setting inside a toolset, that disables one tool. If your rebuilt list lacks that entry, it is dropped, the tool follows the toolset's settings, and it can become enabled without anyone intending it.

The safer script reads the agent first, edits what needs to change, and sends back everything in `tools` that should survive, with particular attention to entries that turn tools off.